A developer maintains a recipe app that tags user-submitted dishes through the Claude API. Her config file has always held a dated model string, `claude-haiku-4-5-20251001`, because she likes knowing exactly which model runs in production. While upgrading to Claude Haiku 5.5, she spends several minutes hunting for the equivalent dated string and finds none.

No dated string exists. On the Claude API, the model ID for Claude Haiku 5.5 is `claude-haiku-5-5`. That ID is fixed, carries no date suffix, and has no separate alias. Claude Haiku 4.5 could be called as either `claude-haiku-4-5-20251001` or `claude-haiku-4-5`, and the one new ID replaces both. Her Messages API request body changes its `model` field:

```json
{
  "model": "claude-haiku-5-5",
  "max_tokens": 16000,
  "messages": [{ "role": "user", "content": "Tag this dish: mushroom risotto" }]
}
```